**Briefing: Anthropic's May 2026 guide to computer and browser use**

**What was published.** On May 13, 2026, Anthropic published "Best practices for computer and browser use with Claude". It is practical guidance for developers who build computer and browser use integrations, in which Claude is sent screenshots and returns click coordinates. Along with the article, Anthropic released a new demo implementation that encapsulates some of the best practices and supplies additional tools for developing on Claude's computer use capabilities.

**Which models it covers.** Unless otherwise noted, the recommendations apply to Claude Opus 4.7 and to the Claude 4.6 family, which the guide lists as Opus 4.6, Sonnet 4.6 and Haiku 4.5. Where advice differs between the 4.6 family and Opus 4.7, the guide calls out the difference inline.

**How settled the advice is.** Anthropic says its findings come from internal experimentation and may be updated as new models and techniques emerge.

**The leading recommendation.** The guide treats click accuracy as the foundation of any computer use integration. When clicks miss, forms don't get filled, buttons don't get pressed and workflows fail. Anthropic names one change as the single highest-impact optimization: downscale screenshots before sending them to the API.

**Limits in both directions.** Anthropic advises against sending unscaled, native-resolution screenshots. Unless the images happen to be below the API's resolution limits already, it calls this the most common cause of poor click accuracy. Shrinking too far is also discouraged. Below 960x540, the guide says, too much detail is lost for the model to identify small UI elements accurately.